Wind speed once appeared in the wave-height slot of a sailing forecast widget. Its code took the first piece of text from Claude Opus 5.6, parsed it, and unpacked the values in the order they arrived.

Structured outputs in the Claude API hold the reply to a JSON schema, but the order of values can vary. Three habits fix the widget. Check `stop_reason` before parsing, because Claude Opus 5.6 and Claude Sonnet 5.6 can end with `schema_enforcement_failed`, and that response must be discarded. At `end_turn`, take the JSON from the last `text` block. Then read each value by key.

```python
import json

if response.stop_reason == "end_turn":
    texts = [b for b in response.content if b.type == "text"]
    data = json.loads(texts[-1].text)
    wind, waves = data["wind_knots"], data["wave_height_m"]
```

Here `response` is the result of `client.messages.create()` in the Python SDK.